Surviving a process restart and tolerating simultaneous writes from several machines are the two properties to look for in storage behind a production multiagent harness on the Claude API. The Python orchestration mode example, which fans tasks out to parallel subagents, is intentionally small and uses a local JSON file as its journal. Exchanging that file for a store with both properties is a typical step toward real workloads, known as durable journaling.